Claude for Excel is used by one customer's analysts to build and update coverage models, separate signal from noise and pressure-test their work. The customer, quoted on Anthropic's Claude for financial services page, said its investment professionals live in data and analytical models and that Claude for Excel "meets them there." It described the gain as "a step-change in efficiency."